**Bookkeeping fields in the claude-for-manufacturing quality register record**

The claude-for-manufacturing plugin, in the GitHub repository anthropics/claude-plugins-official, keeps a quality register: a database with one row per NCR, from which the Quality Register dashboard is rebuilt. Two skills write the rows. `ncr-writeup` writes the NCR and creates, updates and closes the row. `root-cause-capa` drafts the 8D investigation and adds the investigation fields. Besides describing the problem, each row records its own history, and the quality register record contract (version 1) defines how.

Two provenance fields are required and are written by both skills. `last_written_by` is a string holding either `ncr-writeup` or `root-cause-capa`, and `last_written_at` is a timestamp with zone. Together they identify the most recent write.

A third provenance field looks back to the start. `first_recorded_at` is a required timestamp with zone that `ncr-writeup` produces, and its value is kept from the first write. The banner's date is the oldest `first_recorded_at` among the rows.

Closure has its own pair of fields, both produced by `ncr-writeup`. `closed_at` is a timestamp with zone or null, and records when the user said to close the NCR. `closed_by` is a string or null, and records who said so, exactly as they gave it. Both are required only when `status` is `closed`.

Rows also carry a required integer, `contract_version`, which both skills write. If a row has an older version, the Quality Register page reads the fields it knows and treats the rest as absent, following the rules in the contracts README.